**testdino-health**

`testdino-health` is a skill in the TestDino plugin, which is published in the anthropics/claude-plugins-community GitHub repository. The plugin connects Playwright, CI/CD and AI coding agents to a team's test data through the TestDino MCP server. The skill applies in four situations: the user wants to check TestDino connection status, validate their PAT, discover the organizations and projects available to them, or find the right `projectId`, the value that identifies a TestDino project. For each of these requests, the skill has Claude use TestDino's `health` tool first.